Two things drive a Claude Enterprise bill, according to Anthropic: how many tokens are used, and which model is doing the work. An admin trying to understand the bill therefore has both usage and model choice to look at. This explanation comes from the 45-minute Anthropic webinar for enterprise admins called "Controlling Cost and Maximizing Value: Guidance for Enterprise Admins".